A network architect is reviewing how developer laptops reach servers. A colleague tells her that Claude Desktop now has a list of approved hosts, so laptops can't reach anything else and the planned network rule can be dropped.

She should keep the rule. The list is the `sshHostAllowlist` key in Claude Code's managed settings, deployed for users who sign in to Desktop with a Claude account. It governs which hosts Claude Desktop connects to for SSH sessions, which run Claude Code on a remote machine. It doesn't govern network egress, the traffic that leaves a machine. For example, it doesn't restrict `ssh` commands that Claude runs through the Bash tool.

An organization that needs a hard boundary should pair `sshHostAllowlist` with its own network or zero-trust controls.